**I'd like to send screenshots to Claude Sonnet 5.5 and get written bug reports back. Will that work, and how recent is what the model knows?**

Yes, that matches what the model handles: Claude Sonnet 5.5 takes text and images as input and produces text as output. There is room for plenty of surrounding material, since the context window is 1M tokens. A single reply on the synchronous Messages API can run up to 128K tokens.

As for recency, two dates are published and they coincide. The reliable knowledge cutoff, meaning the date through which the model's knowledge is most extensive and reliable, is June 2026. The training data cutoff is June 2026 as well.